**When someone changes an attestation, do the old and new status both land in `entity.data` in OCSF?**

Only the new one does. For the Claude Compliance API's Security posture activity `org_security_control_attestation_updated`, the Open Cybersecurity Schema Framework (OCSF) 1.6.0 mapping sends `status`, the attestation's value, to `entity.data.status`. The value before the change, `previous_status`, goes to `unmapped.previous_status`. The other two fields are `control`, which becomes `entity.uid`, and `review_date`, the attestation's end date, which becomes `entity.data.review_date`. Copy all four unchanged, and omit the attribute when its field is absent or `null`. This fragment comes from an activity with no `review_date`:

```json
{
  "entity": {
    "uid": "mdm_chat_required_organization",
    "data": { "status": "completed" }
  }
}
```